Values for human review, safeguards storage and transcripts storage come back with a workspace when it is archived through the Claude API. In the example 200 reply of the beta Archive Workspace endpoint, `transcripts_storage` has type `"internal"`, `safeguards_storage` also has type `"internal"`, and `human_review` has type `"disabled"`. A client reads all three from the workspace's `inference_data_privacy` object.